**Code review flagged my Compliance API backfill for overwriting the cursor with `null`. What should the loop look like?**

Guard the assignment so that a `null` `last_id` leaves the cursor as it was. This pseudocode walks the Activity Feed toward older entries:

```text
cursor = stored_cursor
loop:
  if cursor is not null:
    page = GET /v1/compliance/activities?after_id={cursor}&limit=100
  else:
    page = GET /v1/compliance/activities?limit=100
  store(page.data)
  if page.last_id is not null:
    cursor = page.last_id
  if not page.has_more: break
persist(cursor)
```

With no stored cursor, the first request omits `after_id`. Each page is stored before the cursor moves past it, and `persist(cursor)` runs only once the loop has exited. `has_more` decides when to stop, since a page can hold fewer than `limit` activities while more remain. Cursors are opaque strings, so pass them back unchanged, and reuse the same one when retrying a failed request.